`ant beta:sessions connect --web` (ant CLI 1.32.0 or later) has three recovery steps when the Claude Managed Agents session viewer doesn't open or the tab shows an error. Follow them in order on the machine running the CLI:

1. Paste the printed URL into a browser's address bar within 2 minutes of printing. With no browser there, skip to step 3.
2. If that fails or the time has passed, press Ctrl+C, rerun with `--no-browser`, and paste the new URL.
3. If the new URL also fails, press Ctrl+C, run without `--web`, and use the terminal view.